**Handling `stop_reason: "refusal"` from Claude Fable 5**

`stop_reason: "refusal"` marks a Claude Fable 5 turn that was blocked, and it is the signal to change models rather than try again. Resubmitting the same request to Fable 5 is refused again, because the refused content is still in the conversation history and re-triggers the block. Retry on the fallback model, Opus 4.8, instead. Also set a separate indicator so that your router stays on the fallback model for the rest of the conversation.